Claude API, Claude Platform on AWS, and Claude Models on Google Cloud (Anthropic managed) each offer the web search tool in two products: the Messages API and Managed Agents. All models are covered in both products on these three platforms. Microsoft Foundry (hosted on Anthropic) also has the tool, which supplies Claude with current web content and citations, and there it is listed for the Messages API on all models.